Two results puzzle a developer testing a Claude transcript archive for a group of companies. One organization shows no on-device browser conversations at all. In another, a conversation that a tester deleted from the side panel is still returned.

Both can follow from how the Compliance API treats Claude in Chrome local sessions, which run on the user's machine and carry `product_surface` `claude_in_chrome`. They are not captured while HIPAA readiness is enabled for the organization, or while zero data retention (ZDR) is in effect for those sessions, so those two conditions are the first to check for an empty list.

After capture, a local session stays when the user deletes the conversation. It also stays when the user deletes the scheduled shortcut, a saved prompt that runs on a schedule, that started it. The endpoints require Claude Enterprise.